**Q: A colleague used the word "stop" about Claude Managed Agents async tools as if it were a technical term. Isn't it just "everything shuts down"?**

A: It is a defined term, and it is narrower than that. In a session with async tools (beta), a stop halts the agent, but it usually leaves the agent's scripts open. Scripts are the short programs that the agent writes to call its tools, and one stays open until the server ends it or until its code has completed with every call having a result.

The budget causes a stop, a refusal causes a stop, and so do many errors. In each case, don't conclude from the halted agent that its scripts have ended too. A script that started a slow tool call before the stop can still be open.